The 4-hour re-read and the daily 15-day re-read are the two additions that a full-feed Compliance API integration needs in order to catch late Security posture activities. The first sets `created_at.gte` to 4 hours back on every run against `GET /v1/compliance/activities`. The second runs the same loop once a day with a 15-day look-back window, which also reads an activity that becomes queryable up to 14 days after its `created_at`. Both drop activities whose `id` is already stored.